A deployment assistant built in Rails shows an operator two buttons whenever the agent pauses before an action. The developer has wired up the buttons but needs to pass the operator's choice back to the session.

Claude Managed Agents takes that choice as a `user.tool_confirmation` event. A call is paused when its `:"agent.tool_use"` or `:"agent.mcp_tool_use"` event has `evaluated_permission == :ask`. In the Ruby SDK, answer it with `client.beta.sessions.events.send_`:

```ruby
client.beta.sessions.events.send_(
  session.id,
  events: [{
    type: "user.tool_confirmation",
    tool_use_id: event.id,
    result: "allow"
  }]
)
```

Here `event` is the paused tool-use event, and its id goes in `tool_use_id`, which tells the session which call is being answered. `result` is either `"allow"` or `"deny"`, so the approve button sends the first value and the reject button sends the second.